A designer laying out menus for a desktop app built on GPL code wants to know what a legal information screen should say and where it can go. The GNU General Public License version 3, reproduced in the third-party notices of the GitHub repository anthropics/skills, defines the term "Appropriate Legal Notices."

An interactive user interface displays them to the extent that it includes a convenient and prominently visible feature doing two things. It displays an appropriate copyright notice. It also tells the user that there is no warranty for the work (except to the extent that warranties are provided), that licensees may convey the work under the license, and how to view a copy of the license. To convey means enabling other parties to make or receive copies.

On placement, if the interface presents a list of user commands or options, such as a menu, a prominent item in that list meets the criterion.